# Code review: moving a Microsoft Foundry client to Microsoft Entra authentication

**Change under review:** a TypeScript service that calls Claude via Microsoft Azure AI Foundry with `@anthropic-ai/foundry-sdk` replaces its API key with Azure AD (Microsoft Entra) authentication.

```ts
import { AnthropicFoundry } from '@anthropic-ai/foundry-sdk';
import { getBearerTokenProvider, DefaultAzureCredential } from '@azure/identity';

const credential = new DefaultAzureCredential();
const scope = 'https://ai.azure.com/.default';
const azureADTokenProvider = getBearerTokenProvider(credential, scope);

const client = new AnthropicFoundry({
  azureADTokenProvider,
  resource: 'example-resource',
});

const message = await client.messages.create({
  model: 'claude-sonnet-5-6',
  max_tokens: 1024,
  messages: [{ role: 'user', content: 'Hello, Claude!' }],
});

console.log(message.content);
```

**On the goal.** The Anthropic SDK for Microsoft Foundry offers Azure AD authentication for enhanced security, as a replacement for an API key. Passing an `azureADTokenProvider` to the `AnthropicFoundry` constructor is the way to turn it on, and this change does so.

**On the imports.** Both lines are right. `AnthropicFoundry` comes from the Foundry package, whereas `getBearerTokenProvider` and `DefaultAzureCredential` come from a separate package, `@azure/identity`.

**On the construction.** The order is correct: create the credential, define the scope, hand both to `getBearerTokenProvider`, and give the resulting provider to the client. The constructor call contains no `apiKey`, which matches this setup. Before merging, replace `'example-resource'` with the service's actual Foundry resource name.

**On the request.** The author asked whether `client.messages.create` needs changes after the switch. It does not. The call to `claude-sonnet-5-6` looks the same under either authentication method, and the reply is still read from `message.content`.

**Verdict:** approved once the resource name is filled in.